# Five Customer Deployments of Claude Managed Agents Compared

When Anthropic announced Claude Managed Agents, its APIs for building and deploying cloud-hosted agents, it described what five companies had built. All descriptions and speed figures below are Anthropic's.

| Company | What it built | Reported speed or scale |
|---|---|---|
| Notion | Delegation of work to Claude directly inside a team's workspace, in private alpha inside Notion Custom Agents at the time of the announcement | Dozens of tasks can run in parallel while the whole team collaborates on the output |
| Rakuten | Enterprise agents across product, sales, marketing and finance that plug into Slack and Teams | Each specialist agent was deployed within a week |
| Asana | AI Teammates, collaborative AI agents that work alongside humans inside Asana projects | Advanced features were added dramatically faster than otherwise possible |
| Vibecode | A path from prompt to deployed app, with Managed Agents as the default integration | Users spin up the infrastructure at least 10x quicker than before |
| Sentry | Its debugging agent, Seer, paired with a Claude-powered agent | The integration shipped in weeks instead of months |

The outputs differ as much as the settings. Notion's engineering users ship code, and its knowledge workers produce websites and presentations. Rakuten employees assign tasks and receive deliverables such as spreadsheets, slides and apps. Asana's AI Teammates take on tasks and draft deliverables. At Sentry, the Claude-powered agent writes the patch and opens the pull request (PR), so a developer moves from a flagged bug to a reviewable fix in one flow.